**How regulatory-legal separates always-on feeds from subscriptions**

Every watched regulator gets its own row among the free feeds, which are labelled "always active". That row says whether updates come from the Federal Register API, from RSS or by manual means, and gives either an endpoint or the words "manual entry". Paid services are conditional: they are listed only if configured, under the columns Service, Subscription and Alerts, with one row for a paid feed provider and its alert names and another for CourtListener and its tracker names. This layout belongs to the feed configuration template of the regulatory-legal cold-start-interview skill in Anthropic's claude-for-legal repository.